Independent verification of the audit events about Anthropic staff access rests on a record that is signed and only ever appended to. An organization can check that record without relying on Anthropic's serving systems. It contains the Access Transparency events recorded after its creation, in addition to their delivery on the Compliance API Activity Feed, and earlier events are not committed to it. This record is the organization's transparency log (beta).